**Same JSON, new Go types: Claude API messages in SDK v2**

On the wire, a message sent by v2 of the Claude API Go SDK (API version `2026-10-21`) looks as it did in v1, with one difference: the keys of a beta system message come in another order. Programs that construct turns with `NewUserMessage`, `NewAssistantMessage`, or `NewBetaUserMessage`, or that convert a `Message` or `BetaMessage` with `ToParam`, keep working as written. What changed is the Go type. The single struct with `Role` and `Content` became a union with one pointer field per role, `OfUser`, `OfAssistant`, and `OfSystem`, in both `MessageParam` and `BetaMessageParam`.